# Teacher plan and student materials compared in ELA differentiation

For an English language arts lesson, the `k12-lesson-differentiation` skill in Anthropic's anthropics/k12-teacher-skills repository calls for one teacher-facing differentiation plan and three student-ready materials, one per tier. The skill's ELA reference, `references/ela.md`, treats the two kinds of document differently.

| | Teacher document | Student materials |
|---|---|---|
| Number | 1 | 3 |
| Page limit | 3 pages at most | 2 pages at most, each |
| Scope | All levels in one document | One tier each |
| Teacher notes, look-fors, rationale | Belong here | Excluded |

What the tiers have in common is recorded under `shared` in a file named `differentiation.json`. The key `shared.anchor_task` stores the shared text plus the essential question. The keys `shared.t1` through `tN` store the core reading and writing tasks used by all tiers, with a single task under each key.

The split between teacher and student audiences also appears inside each task, which is written with two facets. The `teacher` facet is a plain sentence giving the difficulty and what to watch for. The `student` facet is the task itself.

Student materials pull tasks in one at a time with a block of this shape:

```json
{"type": "from_shared", "key": "tN", "label": "N"}
```

Task text is identical on all three tiers and is never re-typed. The tiers differ in what surrounds the task, such as a scaffold block placed directly above it for the Below tier or a "Go further" extension for the Above tier.